The `auto` permission policy in Claude Managed Agents, written `permission_policy: { type: "auto" }`, means that a tool call can pause and wait for approval. The application responds from the loop in which it handles the session's streamed events. For a run that nobody is watching, the correct response is `deny`. Code should never reply `allow` to every paused call.

```typescript
{
  type: "agent_toolset_20260401",
  default_config: { enabled: true, permission_policy: { type: "auto" } },
}
```